The confirmation that `/branch` prints in the Claude Code CLI contains two session IDs: one for the new branch you are now in and one for the original session. `/branch` copies the conversation into that new branch, so the original is unchanged on disk and still listed in the session picker. To go back to it, run `/resume <original-name>`, or give `/resume` the original's ID from the confirmation.